A public library's cataloguing tool uses Claude to suggest subject tags for new books. Its two volunteer developers keep scores in a shared spreadsheet that has drifted out of step with the code, and neither can tell which number belongs to which version of the test set.

When they build an eval (inputs, runner and grader) with the claude-api skill's `/claude-api build-eval` and choose to commit it, the workflow stages the files, writes the `.gitignore` lines, and commits with a message that names the flow and the baseline score. The flow is the eval's directory name under `.claude/hillclimb/<flow>/`, and the baseline score is the result of the full baseline run. For a flow called `subject-tags`, the message names `subject-tags` and states that score, so the repository history itself ties the number to the committed eval.